The Claude support messenger and the matching email thread form a single conversation. Every reply from Anthropic's team appears in the messenger and is also emailed to the address on the Claude account that was signed in when the conversation started. Replying to that email continues the same conversation. Returning to the chat is not required, and the chat window can be closed at any time without missing a reply.